**Tracing a 403 on the managed settings load**

A 403 on `/managed/settings` has two possible origins in a Claude apps gateway deployment: the IP checks configured under `access_control`, or a proxy or web application firewall sitting ahead of the gateway. The settings route itself never produces that status. An IP-check rejection leaves an `access.denied` event, including the reason, in the audit log. Once the lists or the front end are fixed, the developer relaunches `claude`; their sign-in was kept throughout. In Claude Code, this failure surfaces at startup or `/login` as `Claude Code may not be enabled for your organization`.